**Finding why a run died after rate limiting**

The events of the failed threads are the place to look when a workflow run in Claude Managed Agents (beta) ends without stating a cause. A thread whose retries ran out, after rate limiting or model overload, shows a `session.error` with `retry_status.type` of `exhausted` on its own stream. Whether that failure ends the whole run depends on the agent-written workflow program. When it does, the run's ending says nothing about rate limits or overload; it reports only `program_error`.